An organization owner in Claude for Government who needs to find out why members can't use Claude should open the admin view of the web portal and look under Settings, where the Readiness page shows the blockers. To see which role and which seat tier a given member holds, the owner looks under People instead, at the page named Users.